Claude identity verification for an individual calls for two things to be ready. The first is a valid government-issued photo ID, and it has to be the physical document, in hand. The second is a phone with a camera, because the person may be asked to take a live selfie with it. Anthropic uses this process to confirm who is using Claude.